When Zoom authentication looks valid yet API calls still fail, three things are worth verifying: the app type, the scope level and any assumptions about account ownership. The grant type must also fit the app, since `authorization_code` depends on an app and redirect setup supporting user consent and `account_credentials` depends on S2S flow support. The Zoom plugin's OAuth runbook, in the partner-built plugin for Claude, calls this the Flow-to-App-Type Guardrail.